A developer building a recipe suggestion app plans for launch week and assumes that the only thing holding traffic back is how fast her own servers can send requests to Claude. Her capacity plan has no line for restrictions on Anthropic's side.

The plan needs two such lines, because the Claude API enforces both rate limits and spend limits. Rate limits cap requests per minute (RPM) and tokens per minute (TPM). Spend limits cap the monthly cost of API usage. Anthropic applies them to prevent misuse and to manage capacity.

She should compare her expected peak-minute traffic with the values at `https://platform.claude.com/spending/rate-limits`, and her expected monthly cost with the values at `https://platform.claude.com/spending/spend-limits`. Both pages are in the Claude Console.